**Contextual retrieval: cost and benefit**

Contextual retrieval has Claude write a snippet that places each chunk within its larger document before the chunk is indexed. Producing those snippets requires additional API calls, so the technique adds both processing time and cost to a RAG (retrieval-augmented generation) pipeline. In return, it can significantly improve retrieval accuracy for complex documents where context matters.